**Without forced tool choice, how do I get Claude Fable 5.2 to call my `search_inventory` tool with well-formed input?**

Combine three things. Leave `tool_choice` at `auto`, mention `search_inventory` by name in your instruction, and set `strict: true` on the tool definition. That last setting is strict tool use, which makes the call conform to your schema.

First ask whether you need a tool call at all. If forcing the tool was only a way to receive schema-valid JSON, JSON outputs do that job on Claude Fable 5.2.

One exception applies. In an organization with customer-managed encryption keys, Claude Fable 5.2 and Claude Mythos 5.2 offer neither strict tool use nor JSON outputs. There you still use `auto` and the instruction, but you omit `strict` and validate the tool input in your own code.